**Q: I'd like to group Claude models by family in our dashboard, you know, the Opus ones together, the Sonnet ones together. Does the beta Models API have a type for that, and what values can it take?**

It does. The type is `BetaModelLine`, and it identifies a Claude model line such as `opus` or `sonnet`. The reference lists five values: `"haiku"`, `"sonnet"`, `"opus"`, `"fable"` and `"mythos"`.

That list is not closed. Anthropic's reference for the beta Models API says "More lines may be added as new values." A dashboard that groups by line should therefore have a way to display a value outside those five, instead of assuming the set will stay the same.